Proprietary data lakes, financial models and internal research are material that an institution's AI agents can reach through native connections to Databricks, Snowflake and Box. These three connections are the enterprise analytics integrations of the Financial Analysis Solution (FAS), Anthropic's foundation for building AI agents geared towards financial services use cases.